On Friday afternoons, Priya, a customer support lead, has three jobs left: send in her own update, read what her agents reported, and write a recap of the week. Her company handles these through Geekbot, an assistant for Slack and Microsoft Teams that automates team updates and surveys. She would like to do them from Claude.

Connecting Geekbot to Claude covers all three. Geekbot's Claude marketplace listing says a connected user can submit standup reports (short regular progress updates), answer daily check-ins, create polls and surveys, review team updates, read status reports and summarize weekly recaps. Priya would add Geekbot with the "Add to Claude" link at claude.com/marketplace/plugins/geekbot.

One condition comes first: the listing states, "This feature requires a Geekbot paid plan." She should confirm her company's plan before counting on it.